**Decrypt first, then load? Or one pipeline?**

*I've created `<database>_restored` to test a self-hosted Claude Managed Agents backup on Kubernetes. Do I have to decrypt the dump to disk before loading it?*

No separate file is needed. The `age` encryption tool (version 1.4.0 or later) decrypts the backup, and its output is piped into `pg_restore` with `PGSSLMODE=require` set:

```bash
age -d -i cma-backup.agekey cma_server-<old-version>.dump.age \
  | PGSSLMODE=require pg_restore -d '<connection-string-for-restored-database>' --no-owner --exit-on-error
```

Replace `cma-backup.agekey` with the path of your backup key and `cma_server-<old-version>.dump.age` with the path of your backup. The connection string names `<database>_restored`. Use a `pg_restore` whose major version matches your database server's. The backup passes if the load finishes with no error.